Less than 3 months of cash runway turns the indicator red, while 3–6 months earns yellow. Green starts at 6 months, although that figure is flagged for confirmation with the business owner rather than fixed. These bands are the default cash runway thresholds of the business-pulse skill, which ships in the Small Business plugin from Anthropic's knowledge-work-plugins repository.